A bookkeeper using an invoice-parsing tool keeps getting the message "paste your receipt as a base64 string," and she has no idea how to produce one. Another tool she uses asks for a local path instead. Tomás, who maintains the first of these Model Context Protocol (MCP) servers, wants to know whether this awkwardness is recognized.

It is the exact problem that the MCP File Uploads Working Group aims to solve. Its charter, first dated 2026-04-23, observed that servers needing a file from the user resort to prose instructions asking for base64 strings or local paths. Two harms follow: the user experience is inconsistent, and encoding details are pushed onto end users. The group's intended remedy is declared file inputs that let hosts show native file pickers, proposed in the draft SEP-2356.